A team lead typed her company's negotiated rates into `~/.claude/settings.json`, ran `/usage` in Claude Code, and still saw list prices. Passing the same JSON with `--settings` changed nothing.

The key she wrote, `modelPricing`, reports spend at an organization's own rates, but it is managed-only. Claude Code ignores it in user, project and local settings, in `--settings`, and on Windows in the user-writable HKCU registry. It also requires v2.1.242 or later.

She needs an administrator to deploy the key through one of four routes: server-managed settings, an MDM policy, a `managed-settings.json` file, or a policy helper. If the administrator chooses server-managed settings, each session reports costs at list price until that session's settings fetch has confirmed the setting, so a list-price figure early in a session doesn't by itself mean the deployment failed.